Once the client's connection and the TLS handshake check out on a Claude Enterprise MCP tunnel, the remaining question is how the proxy routed the request to your MCP server. Its log holds either your server's status in a `request completed` line or a proxy error. For a redirect or a `421`, look under "Proxy errors". A mistake in the path of the connector URL is one possible cause of a different status, `404`. If the tunnel is a research preview one, these steps assume release 3.0.0 or newer.